A video platform's backend, written in Go, lets an agent request transcodes, and the longer clips need about eight minutes each. The team wants to know how long one such job may run before the library stops waiting. The agent is built on Claude Managed Agents, and transcoding is a custom tool, which the application executes itself through the SDK's session tool runner.

That runner, offered in Python, TypeScript and Go, gives each custom tool call 325 seconds. An eight-minute transcode goes past the limit. Because this team works in Go, it can change the limit with `ToolTimeout` and keep the runner. A team whose calls need longer than the runner allows has another route: writing its own event loop, starting from the reference custom tool loop that exists for Python and TypeScript.